A freelance bookkeeper has linked Claude to his Microsoft 365 account and has heard that Claude can fetch entire files from it. Before handing over a client's document, he wonders what Claude would be handling: the original he keeps in Microsoft 365, or something else.

It is a copy. According to Anthropic's Claude changelog, when Claude requests a full file through the Microsoft 365 connector, "Claude works from a copy of the file saved in the session."

Requesting the full file, instead of only the text extracted from it, is possible only in Claude apps that can save files. For the bookkeeper, the sequence is short: in such an app, Claude asks the Microsoft 365 connector for the full file, a copy is saved in the session, and Claude does its work from that saved copy.